A pull-request review bot is a few turns into a review when the team's strict typing policy turns out to apply. Rewriting the bot's opening prompt would make the cached conversation miss the cache.

With the Claude Messages API in Python, the bot enables automatic prompt caching through the top-level `cache_control` field and appends a mid-conversation system message, an entry with `"role": "system"` at the end of `messages`. Earlier turns stay byte-identical, so a prefix cached by the previous request is still read from cache.

```python
client = anthropic.Anthropic()

response = client.messages.create(
    model="claude-opus-5-6",
    max_tokens=1024,
    cache_control={"type": "ephemeral"},
    system="You are a code review assistant. Be concise.",
    messages=[
        {"role": "user", "content": "Review process() in utils.py for performance issues."},
        {"role": "assistant", "content": "For large inputs, consider a generator."},
        {"role": "user", "content": "Now review the calling code that invokes process()."},
        {"role": "system", "content": "From now on, every suggestion must include explicit type annotations."},
    ],
)
```

Caching starts once the conversation meets the minimum cacheable prompt length.